**Q: Do I need a mapping table to join team IDs from the usage report to the activity resources? And what is the row with no group ID?**

No mapping is needed. With `group_by[]=rbac_group_id`, the legacy Claude Enterprise endpoint `GET /v1/organizations/analytics/usage_report` returns the RBAC group (team) in the tagged `rbac_group_...` spelling, the same one the activity resources use. A team has one ID across resources, and you can pass it back as an `rbac_group_ids[]` filter value:

```bash
curl -G https://api.anthropic.com/v1/organizations/analytics/usage_report \
    -H "Authorization: Bearer $ANTHROPIC_API_KEY" \
    -d 'starting_at=2026-09-01T00:00:00Z' \
    -d 'rbac_group_ids[]=rbac_group_012rppKaSVsmTo6NqRDXQXNF'
```

In a grouped bucket, a null `rbac_group_id` marks the single unassigned row, which covers users who were in no group on that UTC day. The key needs the `read:analytics` scope.